The lint and test jobs on a data engineer's pipeline repository run only on a nightly timer, and he is puzzled that commits pushed by Claude show no checks during the day. When CI isn't running on commits from the Claude Code GitHub Action, look at the triggers of the CI workflow itself. They have to include the events that Claude's pushes produce, such as `push` or `pull_request`.

He adds a pull request trigger to the `on:` block of his CI workflow:

```yaml
on:
  pull_request:
    types: [opened, synchronize, ready_for_review, reopened]
```

Correct triggers aren't enough in one case. GitHub doesn't start workflows on commits made with the default `GITHUB_TOKEN`, so he also confirms that the action's step doesn't pass `github_token: ${{ secrets.GITHUB_TOKEN }}`.